**Midway through a tool call, my server sometimes needs one more detail from the person chatting with Claude. Is there a way to ask them directly?**

There is, and it's called MCP elicitation. On MCP (Model Context Protocol) specification version 2026-07-28, your server can ask the person for input while a tool call is in progress. The request takes one of two shapes: a form or a link. The version condition matters, since this ability is tied to 2026-07-28. Elicitation also has limits. Before building on it, read Anthropic's guide "Ask the user for input with MCP elicitation," which covers where Claude shows these requests, which specification version to target, and what the limits are.